**Briefing: how treatment assignments are made, guarded and revealed**

This briefing concerns the clinical-trial-protocol skill in Anthropic's anthropics/healthcare repository, which drafts preliminary protocols that are not official FDA or IRB determinations. In protocol Section 6.4, the skill has Claude describe the life of a participant's treatment assignment.

The assignment is made after the participant has consented and eligibility is confirmed, and before the first dose. The draft identifies who randomizes: an independent statistician, a central randomization service or the pharmacy. It names the mechanism, which may be sealed envelopes, an Interactive Voice Response System (IVRS) or an Interactive Web Response System (IWRS). It also records the procedure (computer-generated schedule, permuted blocks, stratified randomization) and the allocation ratio, such as 2:1 or 1:1. Any stratification factors are listed, with site, disease stage and age <65 vs ≥65 given as examples.

Once generated, the randomization codes stay sealed in secure storage. Only authorized unblinded personnel may access them.

In a blinded trial, assignments are revealed in one of two ways. Emergency unblinding is permitted when a medical emergency requires knowledge of the treatment. The draft explains how it is done, through a 24/7 phone line or a break-the-seal envelope, and what documentation is required. It must also specify whether that participant continues or discontinues afterward. Planned unblinding happens at a point the draft states, after database lock or after the primary analysis.